Three yes answers tell a startup founder that the initial research phase is complete. The founder must be able to say that the problem is real and specific, that the solution targets the problem validation uncovered (which may differ from the one first assumed), and that the signal gathered is enough to justify building. Anthropic's Founder's Playbook for AI-native startups sets these as the exit criteria for what it calls the Idea stage.